How long does a frozen agent keep reaching the outside? A site-reliability engineer writing a runbook for a static-site publishing agent wants numbers. On a self-hosted Claude Managed Agents server, they differ by channel after a pause:

- **Git:** transfers that go through the server finish or stop within about 10 seconds.
- **Egress gateway:** it can keep sending credentials for 1 minute and hold connections for 2 minutes.
- **Background processes:** they continue until the session's container or pod ends. When a worker runs outside a container or pod, they can survive even after that worker ends.

The runbook's action is the same for all three: stop the sandbox, which handles the background processes and cuts off Git transfers and gateway traffic sooner.